If the first item in a Claude API request's `messages` is a returned summary block that the application put in place of the earlier messages, the pattern is compaction on demand (beta). The application chose the moment by sending a request, and Claude wrote the summary on the server. The developer's part is a loop with two steps, requesting the summary and swapping it in, known as the compaction loop.